`Cd` rules are Claude Code permission rules that control which directories the `/cd` command can move the session to. `Cd` is not a model-invocable tool, meaning that Claude has no way to call it. The rules come into play only when you run `/cd` yourself, so they restrict where the user can take the session with that command.